Counting Claude API requests by tallying exported OpenTelemetry spans can come out too high or too low. It runs high when a destination, the endpoint that receives the spans, gets one span twice; deduplicating on trace ID and span ID corrects that. It runs low when a span is lost before it is delivered, because the API can't resend it. These two behaviors are the delivery rules called "at least once" and "best effort".